A dog-grooming salon owner sees more inquiries arriving from his social media ads than before. He also paid much more for the ads, and each inquiry now costs more. He wonders whether the ads are taking off.

The gotchas file for the growth-pulse skill in Anthropic's small-business plugin (repository anthropics/knowledge-work-plugins) reads this pattern differently. Rising spend together with rising cost per lead means the channel is saturating, that is, running out of audience, not scaling. Cost per lead is what the owner pays for each prospective customer. The file calls "It's working, spend more" the single most expensive wrong call the skill can make.

In its example, paid social leads rose from 29 to 47, spend went from USD 900 to USD 3,200, and cost per lead went from USD 31 to USD 68. Volume rose because spend rose, while efficiency collapsed.